To connect a WordPress site to Claude through the marketplace plugin, a user authenticates through WordPress.com and then begins chatting. Two routes are named for compatible sites: being built on WordPress.com, or going through the Jetpack plugin. These compatibility and sign-in details are given in the Claude marketplace listing for the WordPress plugin, whose tagline is "Build & publish with WordPress".